Turning a channel name into a channel ID is the opening step when Claude runs `summarize-channel`, a command of the partner-built Slack plugin in the anthropics/knowledge-work-plugins repository. The user gives the command a name, possibly with a `#` in front, and the instructions have Claude remove that leading `#` before the search begins. The tool that performs the lookup and yields the ID is `slack_search_channels`.